While reviewing a pull request for an online tutoring app, Dev notices that the browser code contains the Zoom credential used for signing and builds the signature right in the page. He wonders whether to block the merge. According to the Video SDK reference in the Zoom plugin, found in Anthropic's knowledge-work-plugins repository, he should. It labels signatures a "Common Failure Point" and states that Zoom Video SDK signatures must be generated server-side, adding: "do not ship `sdkSecret` to clients". The same reference marks `sdkSecret` as "server only" in its list of inputs. The fix for this pull request is to remove `sdkSecret` from the client code and move signature generation to the server.